Sample code copied into a Microsoft Foundry project often names Claude Opus 5.6 by its model ID, `claude-opus-5-6`. That value is correct when the deployment kept its default name, because Foundry proposes the model ID as the name of a new deployment. If whoever deployed the model typed something else, for example `my-claude-deployment`, the request should carry that custom string. Foundry requests identify the deployment, meaning the model instance you created, by the name chosen for it, and that name goes in the `model` parameter.